Priya operates several sandbox hosts for a media company and worries about two of them both believing they own the same job. The Claude API's Record Heartbeat endpoint (`POST /v1/environments/{environment_id}/work/{work_id}/heartbeat`, used with the `managed-agents-2026-04-01` beta header) has a guard for this. Its optional string query parameter `expected_last_heartbeat` turns the heartbeat into a conditional update, a technique called optimistic concurrency. The caller states which `last_heartbeat` value it expects, and the endpoint returns 412 Precondition Failed when the actual value differs.

One exception matters when she reads her logs: the server skips the comparison when the work item is in the `stopping` or `stopped` state. Priya normally has no need to send these requests by hand, because the pre-built environment worker in the SDKs and CLI calls the endpoint for self-hosted sandbox environments.